**For freedom-to-operate work with the Patsnap IP Plugin, I assume the skill decides on its own which patents get a full claim analysis?**

It leaves that choice to you. The `ip-fto-search` skill in the Patsnap IP Plugin for Claude handles freedom-to-operate (FTO) research on a confirmed product and its target countries. It screens candidate patents first, then lets the user choose which of them go into claim analysis, and after that it builds claim charts. The skill's stated use case is a product that has been confirmed, together with the countries it targets, so those two things define the scope of the research.